# Post-incident review: a response cache that broke decoding

**System.** An illustrative PHP application calls the Claude API through the Anthropic PHP SDK. The team added a cache as middleware, which is code the SDK runs around every HTTP request. The `middleware` request option takes either a callable receiving the request and `$next`, or an object implementing `Anthropic\Middleware` with a `handle()` method of that same signature. The team chose a callable.

**Intended behavior.** `$next` executes the remaining chain and sends the request. On a cache hit the callable skipped `$next` and returned the stored response. On a miss it called `$next` once and saved the result. Both uses are supported, as is calling `$next` several times for follow-up requests.

**Fault 1: consumed bodies.** To save a response, the callable read its body and then returned the response as it was. The SDK still had to decode that body. A middleware that reads a body has to rewind it, or return `$response->withBody(...)` holding a new one.

**Fault 2: streams.** The same code read streaming responses. A streaming body cannot be rewound, so the only correct treatment is to let it through unread.

**Fault 3: stored errors.** The author expected `$next` to throw on a failed status and placed no check before saving. In fact `$next` hands back a response for any HTTP status, including 4xx and 5xx. The SDK raises its typed exceptions only after the full chain has returned, so error responses went into the cache.

**Fault 4: inflated miss counts.** Middleware lives inside the SDK's retry loop and runs once for each HTTP attempt. A request that was retried passed through the callable again and was counted again.

**Fixes.** The callable now restores the bodies it reads, ignores streams, saves only successful responses, and labels its counter as attempts.